ux-copy, a skill in Anthropic's Design plugin for writing and reviewing interface text, lists the requests that should trigger it. Three trigger phrases are given: "write copy for", "what should this button say?" and "review this error message". The skill also applies in four situations: when a user is naming a CTA (call to action), wording a confirmation dialog, filling an empty state or writing onboarding text.